A fitness studio streams classes through its own Windows app, and instructors keep asking whether the class is being recorded. Tomás, the studio's contract developer, wants a label on screen that covers every state a recording can be in.

The Zoom Video SDK for Windows names those states in the `RecordingStatus` enum. According to the Windows API reference in the Zoom plugin for Claude (repository anthropics/knowledge-work-plugins), it has five values:

```cpp
enum RecordingStatus {
    Recording_Start,
    Recording_Stop,
    Recording_Pause,
    Recording_Connecting,
    Recording_DiskFull
};
```

A simple on/off light would cover only `Recording_Start` and `Recording_Stop`. Tomás writes separate label text for `Recording_Pause`, `Recording_Connecting` and `Recording_DiskFull` too, which gives him five messages in all. He also notes the spelling: the enum carries no `ZoomVideoSDK` prefix, and each value starts with `Recording_`.